**Giving the auto mode classifier a note about a tool result**

A host application sometimes knows something about a tool call's result that the auto mode permission classifier should see. Since version 0.3.236, the Claude Agent SDK for TypeScript has offered a route for that: the host asserts a short note, and the classifier reads the note together with the result. The note is returned from a `PostToolUse` hook at the path `hookSpecificOutput.classifierContext`.

```ts
hookSpecificOutput: { classifierContext: 'Short note about this result.' }
```